**Why thread costs do not add up to the session cost**

Adding up the costs of all threads in a Managed Agents session (Claude API, beta) will not exactly match the session total. The session number includes session runtime on top, and every figure gets its own rounding to the nearest cent. When they differ, trust the session's number, which is the authoritative one and the one used to enforce a budget. The per-thread value, cumulative and at public list rates, is the thread's `usage.list_cost`, which is missing until cost tracking becomes available for that thread.